IAM, **Allowed hosts**, and **Path prefixes** are the three controls that together keep Claude from calling tools at Google's Model Context Protocol (MCP) endpoints with a Google Cloud identity in Claude Tag's federated agent access. Set all three on each Google Cloud connection that applies in the channel:

* **IAM**: don't grant `mcp.tools.call` to the federated identity or its service account. **MCP Tool User** (`roles/mcp.toolUser`), **Owner**, and **Editor** are among the roles that include it.
* **Allowed hosts**: in the **Edit connection** dialog, list each needed service's host instead of `*.googleapis.com` or `www.googleapis.com`.
* **Path prefixes**: list only the REST paths that Claude needs.